**Q: Which imports and which method do I need to type-annotate a Python agent loop that sends self-clearing system messages to Claude Fable 5.1?**

Those are turn-scoped system messages (`role: "system"` with `clear_at: "next_user_message"`), a beta feature, so use the Python SDK's beta surface. The types come from `anthropic.types.beta`: `BetaMessageParam` for the history, `BetaToolParam` for tool definitions, and `BetaToolResultBlockParam` for results. The method is `client.beta.messages.create`, with the header name in `betas`:

```python
import anthropic
from anthropic.types.beta import (
    BetaMessageParam,
    BetaToolParam,
    BetaToolResultBlockParam,
)

client = anthropic.Anthropic()

tools: list[BetaToolParam] = [
    {
        "name": "read_file",
        "description": "Read a UTF-8 text file from the working directory.",
        "input_schema": {
            "type": "object",
            "properties": {"path": {"type": "string"}},
            "required": ["path"],
        },
    }
]
messages: list[BetaMessageParam] = [
    {"role": "user", "content": "Summarize pyproject.toml and README.md."}
]

response = client.beta.messages.create(
    model="claude-fable-5-1",
    max_tokens=16000,
    betas=["mid-conversation-system-clear-at-2026-08-21"],
    tools=tools,
    messages=messages,
)
tool_results: list[BetaToolResultBlockParam] = []
```